**Checklist before my first Claude Academy enrollments request?**

*Starting this Monday. I'd like to line up whatever depends on other people.*

Two items, and the first depends on someone else:

1. **An Enterprise Admin API key with the `read:academy` scope.** Your organization's primary owner creates it in claude.ai, so send that request now.
2. **The latest SDK or `ant` CLI**, if you use one.

Decide where the key will live before it arrives. Whoever has it can read your members' email addresses and course records, so it belongs in a secrets manager. Check eligibility as well: this Admin API endpoint, which lists members' Claude Academy course records, serves Claude Enterprise organizations only and excludes those with HIPAA readiness enabled.